Preparing a year-end summary, a lab director charts monthly spend on Claude's research features. Her team had been using those tools inside Claude chats through the first half of December 2026, yet that stretch seems to be missing from the research total.

The date is the reason. Use of the Claude Science plugin before December 18, 2026 counts as Chat or Cowork spend, not as Claude Science spend, so her team's earlier plugin work sits in those categories. From that date on, once Claude uses one of the plugin's tools or skills in a chat, the rest of that reply counts as Claude Science spend. One exception remains: organizations with restrictions such as HIPAA or customer-managed encryption keys still have plugin use counted as Chat or Cowork spend.